A driver, in the Anthropic SDK browser and computer toolsets, is the component that operates the browser or desktop. You supply it, along with the browser or desktop it controls. The agentic loop is work the SDK can take over: its tool runner can run that loop for you. These toolsets are in beta in the Python and TypeScript SDKs.